**I wanted to use `updated_at` to spot edited project documents in the Claude Compliance API, but it's null on every one. What does a document entry actually give me?**

That null is expected: `updated_at` is reserved for future use and is currently always null, so it can't reveal edits. A plain text document returned by `GET /v1/compliance/apps/projects/{project_id}/attachments` is a `ProjectDoc` object with these fields:

- `type`: `"project_doc"`
- `id`: the document identifier, such as `claude_proj_doc_abcd`
- `created_at`: a string
- `filename`: the display name, such as `document.txt`
- `mime_type`: always `text/plain`
- `updated_at`: the last-modified timestamp, null for now

To read the text itself, pass the `id` to `GET /v1/compliance/apps/projects/documents/{claude_proj_doc_id}`.